**How to Set Up and Use the JFrog Plugin in Claude Code**

**Step 1: Install.** JFrog's plugin for Claude Code is installed with this command:

```
claude plugin install jfrog@claude-plugins-official
```

**Step 2: Authenticate.** The plugin brings JFrog Platform Skills and MCP tools together with simple authentication. JFrog's marketplace listing says that it provides reliable, native access to the entire JFrog Platform. Both installation and authentication must be complete before use.

**Step 3: Ask in plain language.** Talk to Claude Code in natural language as you normally would. Relevant requests are passed through JFrog to be acted on. The listing suggests starting with prompts such as these, in which `package-name`, `X.Y.Z`, `artifact-name` and `repo-name` stand for your own values:

- "Is it safe to upgrade to package-name version X.Y.Z?"
- "Show me curation audit events from the last 7 days"
- "Which build produced artifact-name in repo-name?"
- "Which MCP am I allowed to install?"
- "Provision a new project and create a local NPM repository for it."

**Step 4: Combine tasks.** A single prompt can also drive a workflow with several steps. The listing's example joins three of them, namely listing repositories, downloading a package and checking that package: "Show me available repositories, download package-name from repo-name, and check it for vulnerabilities."